The Messages API is the one API through which Claude Platform lists compaction and preserved thinking, the feature that can keep thinking blocks valid in turns following an API-written summary. Its status reads Beta wherever it is offered: on the Claude API, Claude Models on Google Cloud (Google managed), Microsoft Foundry in both its Anthropic-hosted and Azure-hosted forms, Amazon Bedrock, and Claude Platform on AWS. Supported models vary from one platform to another.